People can only act on the things they notice, and that limit carries into a Claude chat, where asking for help requires already being aware of the problem or opportunity. Some work is better set off by a change that happens later. Requests of that kind suit Claude Duet, because this proactive agent is able to keep looking at the web and at the apps a person has connected, and begin work when something shifts.